# Design note: an audit dashboard across linked Claude Enterprise organizations

**Setting.** Our company has several Claude Enterprise organizations linked under one parent organization, the level to which a Claude Enterprise organization normally belongs. The dashboard reads data with an Enterprise Admin API key and changes nothing.

**Default reach.** We assume that a scope, meaning a permission selected on the key, acts only on the organization where the key is created. That holds for most scopes. Compliance API, group, and audit scopes are the ones that can extend further.

**Combining scopes.** One key may hold scopes from different APIs. The cost panel needs usage reports and per-member limits, so it uses `read:analytics` along with `read:spend_limits`.

**Groups panel.** `read:rbac_groups` reads groups and their members, and `write:rbac_groups` edits them. Both act on groups, which are the property of the parent organization and are shared among its linked organizations. The panel only displays groups, so it takes the read scope.

**Audit panel.** What `read:org_audit` returns depends on the key's reach. When the key reaches all linked organizations, it can read the Compliance API for every one of them. Plugins API coverage is conditional, because the key reads that API only for linked organizations with access to it. A new key with `read:org_audit` reaches only its own organization, so the panel can't assume the wider reach.

**Attestations.** The panel shows who made a Security posture attestation when the endpoint returns that for the organization. `read:org_audit` permits this read, and so does the combination of `read:compliance_user_data` and `read:compliance_org_data`.